AI Fluency for Scientists (beta), a Claude Academy course, is meant for working scientists in the life sciences, whether their work is at the bench, computational or clinical. Learners need no AI experience to take it. Each lesson takes 2 to 7 minutes, and most of the lessons are hands-on exercises carried out in Claude.